**Why are `model` and `product` null on every row I get from `user_usage_report`? I expected them to be filled in automatically.**

They stay null unless you list them in `group_by[]`. On the legacy Claude Enterprise endpoint Get Per-User Token Usage (`GET /v1/organizations/analytics/user_usage_report`), that rule covers `model` (such as `claude-opus-5-5`), `product` (`chat`), `context_window` (`0-200k`), `inference_geo` (`global`), `speed` (`fast`) and `rbac_group_id` (`rbac_group_012rppKaSVsmTo6NqRDXQXNF`). Add `group_by[]=product`, for example, to split each user by product.

Some grouped rows can still be null: code execution has no `model` or `context_window`, and a null `rbac_group_id` is the row for users in no group that UTC day. A user in several groups counts fully in each, so group rows can sum to more than the organization total.